**Support ticket: "The session viewer link I shared doesn't open"**

*Customer:* I ran `ant beta:sessions connect <session-id> --web` on a multiagent Claude Managed Agents session. The viewer opened fine for me. I pasted the printed URL into team chat, and also tried it in a second browser, and neither worked.

*Reply:* Both results follow from how `--web` is built.

The address is good for one opening, within two minutes of being printed. By default the `ant` CLI launches your browser as well as printing the URL, so that automatic launch already used it. Refreshing the original tab is allowed. For your second browser, run the command again and add `--no-browser`, so that you choose where the new link is opened:

```sh
ant beta:sessions connect <session-id> --web --no-browser
```

Leave that process running, because it is the server and it serves the viewer until you press Ctrl+C.

As for your teammates, the Console's session viewer is being served from `127.0.0.1`, your own machine. The page sends its requests to your `ant` process, and that process calls the API, so credentials never reach the browser. A colleague who wants the view should run the command on their own machine.

They should keep the `--web` flag. Without it they get the terminal view, which tracks just the primary thread (coordinator and subagent exchanges included), whereas the browser viewer covers all threads. The terminal view also requires an interactive terminal, and `--web` is the one exception. For automation, use `ant beta:sessions:events stream` and `ant beta:sessions:events send`.